**Changing or removing a BigQuery dataset**

Removing a BigQuery dataset together with its tables calls for the parameter `deleteContents=true` on a `DELETE` request. Changing just a few fields is a partial update, which carries only those fields and uses `PATCH`. Replacing the dataset in full is done with `PUT`. The bigquery-api skill in claude-tag-plugins lists all three operations against the same REST path, `/projects/{p}/datasets/{d}`, in which `{p}` stands for the project and `{d}` for the dataset.